`read:project_tags` gives an Enterprise Admin API key a view of three things: the organization's tags, the list of values belonging to each tag, and the tags set on each project. `write:project_tags` adds values to a tag's list and sets or removes a project's tags. Both operate on projects throughout the organization, and private projects are included. The Admin API for project tags is in beta.